Before entering a card number to fund a weekend experiment, a hobbyist building a birdsong-journal app pauses. She already pays for Claude Max and wonders whether the subscription covers any programmatic calls.

It may save her the purchase. The October 7, 2026 release notes announced that Claude Max, Ultra, and Team plans included monthly API credits, meaning credits for use of the Claude API. Those three plans were the ones named.

The credits are something a subscriber claims, and the steps are given in the guide titled "API credits for Max, Ultra, and Team plans." As a Max subscriber, she follows that guide first and then decides whether the app needs additional funding. A collaborator on an Ultra or Team plan can consult the same guide.